`leaveUrl` is the single required option of `ZoomMtg.init()` in Zoom Meeting SDK Web Client View, the full-page Zoom meeting interface. It is a string holding the URL to redirect to once the user leaves the meeting. The Zoom plugin's example call adds two more settings, `patchJsMedia` and `disableCORP`, along with `success` and `error` callbacks:

```javascript
ZoomMtg.init({
  leaveUrl: '/meeting-ended',
  patchJsMedia: true,
  disableCORP: !window.crossOriginIsolated,
  success: () => console.log('SDK initialized'),
  error: (err) => console.error('Init failed:', err)
});
```